Claude Code settings follow an order of precedence, and some of the keys are managed-only. The Claude Code settings reference covers that precedence and includes every managed-only key. In the approximate rollout order of the Claude Academy AI-native SDLC playbook, settings come second, right after setting up Claude Code for the organization and just before server-managed settings.